**`/code-review --comment` on GitLab**

This Claude Code command posts review findings as comments:

```
/code-review --comment
```

Version 2.1.257 (September 1, 2026) improved it to work with GitLab merge requests, where it posted its findings by way of `glab mr note`. Earlier versions reported a GitLab merge request as an unsupported target instead of commenting on it.